One team at a corporate-catering group runs a safeguarded Claude ordering analyst on Amazon Bedrock. A sister team, building a hospital meal product that will process protected health information (PHI), has a ticket titled "enable HIPAA readiness" and assumes it touches nobody else.

The two efforts are connected. HIPAA readiness needs a Business Associate Agreement (BAA) with Anthropic. With a BAA, Enterprise Frontier Safeguards (EFS), which is in beta, is not currently available on Amazon Bedrock or on Claude Models on Google Cloud (Google managed). Because the group already uses EFS on one of those platforms, the ticket's first step is to ask the Anthropic account team, and HIPAA readiness stays off until that conversation has happened.